**I got a 200, so how did my stream still fail?**

My wrapper around the beta Claude Messages API checks the HTTP status and treats 200 as success. A streaming call failed partway through and the wrapper never noticed.

**Answer:** A 200 on a streaming call doesn't rule out a later error. The listed error codes come with their HTTP statuses when the API rejects the request before the stream starts. Once the stream has started, the response status is already 200, so any later error arrives through the stream, with no status of its own.

Your wrapper therefore needs to watch the stream contents as well. To identify an error that arrives this way, use `error.details.error_code` if the error has one. If it has none, use `error.type`.